A backend engineer at a publishing house wrote a parser that assumes every Slack attachment record describes a channel. During code review, a teammate asks what happens when the record covers a whole workspace.

The question matters for Get Bundle Target, a beta Claude Tag endpoint of the Claude API at `GET /v1/organizations/claude_tag/bundles/{bundle_id}/targets/{target_id}`. It returns a `BetaClaudeTagBundleTarget`, meaning one Bundle attached to one Slack channel or workspace, and that type is a union of two shapes:

- `BetaClaudeTagSlackChannelBundleTarget`, for a Bundle attached to a Slack channel
- `BetaClaudeTagSlackWorkspaceBundleTarget`, for a Bundle attached to a Slack workspace

The parser needs a branch for each shape. In the example channel response, `type` is `"slack_channel"`. A fallback branch is also worth adding, since more types of target can be added.